**Which Zoom Meeting SDK events tell my app that the video tile order has changed?**

Three callbacks on `IMeetingVideoCtrlEvent`, the event interface of the video controller, cover it, as shown in the Zoom plugin's Windows Meeting SDK guide:

```cpp
void onHostVideoOrderUpdated(IList<unsigned int>* orderList) override;
void onLocalVideoOrderUpdated(IList<unsigned int>* localOrderList) override;
void onFollowHostVideoOrderChanged(bool bFollow) override;
```

The first reports that the host changed the order, and the guide's handler walks the list of user IDs to reorder video tiles. The second reports a change to the user's personal arrangement. The third reports a change in the setting for following the host: `bFollow` is true when the host's order is now being followed and false when the local order is in use.